**Q: Translating an archive of old forum posts, no deadline at all. Cheapest way to run that on my Claude Max API credits?**

Send the job through the Message Batches API. It is the Claude API option for work that doesn't need an immediate response, and it costs 50 percent less. An archive translation with no deadline fits that description well.

The discount matters because the monthly API credits included with Claude Max, Ultra, and Team plans are a fixed amount, $100 USD on Max. Work priced at half the cost draws half as much from that balance, which leaves more for everything else in the linked Console organization. Reserve ordinary requests for cases where a person or a process is waiting on the answer.